**How does my forecast get tied to the call that asked for it?**

*I was going to reply with the tool's name, or maybe the `msg_` ID of Claude's response, so that the result lines up. Which one?*

Neither. In the Claude Messages API, the link is the `id` of the `tool_use` block, the content block in which Claude called your tool. Copy that value into `tool_use_id` on a `tool_result` block, and send the block inside a `user` message. If the call's `id` was `toolu_01T1x1fJ34qAmk2tNTrN7Up6`, the message is:

```json
{
  "role": "user",
  "content": [
    {
      "type": "tool_result",
      "tool_use_id": "toolu_01T1x1fJ34qAmk2tNTrN7Up6",
      "content": "Morning fog, then sun. High of 64°F, wind 15 mph."
    }
  ]
}
```

The block's own `content` field carries the tool's output, here the forecast text.